A volunteer treasurer for a rowing club sees four different cryptic codes starting with a hash sign in the club's accounts spreadsheet and cannot tell what each one is complaining about. The xlsx skill in the excel-demo of the anthropics/claude-agent-sdk-demos repository lists these four common Excel formula errors and what each means:

- `#REF!` is an invalid cell reference.
- `#DIV/0!` is division by zero.
- `#VALUE!` is a wrong data type in a formula.
- `#NAME?` is an unrecognized formula name.

Each code points the treasurer to a different place: the references a formula uses, its denominator, the type of data it receives, or the name it calls. In the skill's workflow, these errors are reported by its `recalc.py` script, and they are to be fixed and the file recalculated. The skill requires that every Excel model be delivered with zero formula errors.